**`expiresAt()` came back empty on my Claude upload. Bug?** *I printed the expiry of a file I'd just uploaded with the Java SDK and got an empty value instead of a date.*

That's expected when the file has no expiry. In the Claude Java SDK, `FileMetadata.expiresAt()` returns an `Optional`, and it's empty for a file without one. Set `expiresInSeconds` on the upload to give the file an expiry:

```java
FileMetadata temporary = client.files().upload(
    FileUploadParams.builder()
        .file(Paths.get("/path/to/doc.pdf"))
        .expiresInSeconds(86400L)
        .build());
System.out.println(temporary.id() + " " + temporary.expiresAt()); // an Optional
```

Call the Files API through `client.files()` with no beta header (SDK 2.56.0 or later). Requests that still send the old `files-api-2025-04-14` header get the expiry value back only when it's set. Expiry isn't a guaranteed-deletion control.